**Message Batch tracing: volume, content, and opt-out**

A Message Batch generates `anthropic.messages.create` spans for its requests at the time the Claude API processes them, as the release notes of December 10, 2026 reported. Large batches can therefore send many spans. Where a telemetry destination is set to Full content, the spans hold each request's prompt and reply. To suppress them for one batch, include a `traceparent` header with the sampled flag off on the request that creates the batch.